Condition 3 of the SIL Open Font License 1.1 bars a Modified Version, meaning a derivative of the font, from using a Reserved Font Name unless the corresponding Copyright Holder gives explicit written permission. A Reserved Font Name is a name specified as such after the copyright statement. The restriction covers only the primary font name as presented to users. In THIRD_PARTY_NOTICES.md of Anthropic's anthropics/skills repository, IBM Plex Mono has the Reserved Font Name "Plex".